**Which Graph permissions do I add in Entra for the Claude Desktop Microsoft 365 connector? Only the ones we tick under Access?**

Those, plus two more. For the connector in Claude for Government, open **API permissions** on the app and add **Microsoft Graph** **Delegated permissions** for:

- `User.Read`, found under **User**.
- `offline_access`, found under **OpenId permissions**.
- Each permission you plan to select under **Access** on the Config page.

The connector asks for `User.Read` and `offline_access` at every sign-in no matter what **Access** contains, so both must be approved. After adding everything, select **Grant admin consent for {your tenant name}** and confirm.